Hana opened a pull request, and an AI agent pushed commits to it on her behalf. She has read every line and wants to vouch for them, but GitHub's interface won't let her approve her own pull request.

Agent Approval Check, from anthropics/claude-code-action, accepts two kinds of human approval. One is a normal GitHub **Approve** review. The other is a comment:

```
/approve <sha>
```

Here `<sha>` is the current head commit, given as 12–40 hex characters. The comment path lets a PR author like Hana vouch for commits an agent pushed for them. Her `/approve` goes through the same write-access verification as any other approver's, so a fork-PR author without write access on the base repository cannot self-count. She counts as **one** approval only; the remaining approvals must come from other reviewers with write access.